The delivery profile in SEP-3415 (MCP Events extension, Final, created 2026-10-05) lists invariants of webhook deliveries on which a web application firewall (WAF), API gateway or ingress controller can base static rules. The method is always HTTP `POST`, and the `Content-Type` is `application/json`. Four headers appear on every delivery: `webhook-id`, `webhook-timestamp`, `webhook-signature` and `X-MCP-Subscription-Id`. A WAF MAY discard any request that lacks one of them, but this is only a cheap pre-filter. The HMAC signature is still the actual security boundary.